A wedding planner's client keeps asking for guests' names in "puffy letters" at each seat. The planner has found a Claude plugin called Bubble Letter Generator and is unsure whether puffy lettering and table seating fall within what it is meant for.

The marketplace description of the plugin's bubble-letter-generator component covers both. It says to use the component when someone wants a name, a list of names, a few words or the alphabet "in bubble letters, balloon letters, puffy letters or graffiti letters". The client's phrase is one of those four terms.

The description also names uses, among them a door sign, name tags, coat hooks and place cards. A guest list is a list of names, and a card at each seat is a place card, so the client's request matches the stated purpose on input, style and use.